A ticket-triage service written in C# runs on a host where the operations team chooses the variable names, and the Claude API key arrives as `MY_API_KEY`. The default `new()` constructor of the Anthropic C# SDK looks for `ANTHROPIC_API_KEY`, `ANTHROPIC_AUTH_TOKEN` or an `ant auth login` profile, and this host has none of them. This is the case that the `ApiKey` property of `AnthropicClient` exists for: a specific key has to be injected.

```csharp
using Anthropic;

AnthropicClient client = new() {
    ApiKey = Environment.GetEnvironmentVariable("MY_API_KEY") ?? throw new Exception("MY_API_KEY is not set")
};
```

The value is read at run time and never written into the code. The `?? throw` clause stops the service with a clear message when the variable is missing. Where no particular key must be injected, the plain default constructor is the form to use.